During a code review, someone asks whether the Claude model string in a configuration file is an alias or a pinned snapshot, and what difference that makes. The explanation of both concepts, together with an account of how Claude model IDs work in general, is on a single Claude Platform page. The reviewer can open https://platform.claude.com/docs/en/about-claude/models/model-ids-and-versions, which is titled "Model IDs and versioning".